Traffic kinds in a Claude API application, for example an interactive path and a nightly job, each get their own latency analysis. Every kind is profiled separately, has its candidate changes ranked separately, and is reported separately. The reason is that a single number blended across them misleads. An application with only one kind of traffic has nothing to split, so the point does not come up in its report.